**Pilot of Claude Desktop with Claude for Government on one machine tomorrow. Prereqs?**

Confirm three things before you begin:

1. **Seat tier:** the test account has one. A seat tier decides which models a member can use and how much. A member without one can sign in, but Claude Desktop offers no models.
2. **Network:** the device can reach Claude for Government.
3. **Rights:** you have administrator rights.

With those in place, open Claude Desktop without signing in and enter the bootstrap address, which is the address that points the app at Claude for Government instead of claude.ai.